**Q: How should I structure a proposal for a new notebook in Claude Cookbooks?**

Cover five parts. In `.github/ISSUE_GUIDELINES.md`, the issue guidelines of the anthropics/claude-cookbooks repository say strong proposals include:

1. **Problem statement**, which says what problem the notebook solves for users.
2. **Claude capabilities**, which names the API/SDK features it demonstrates.
3. **Learning objectives**, which state what users will learn.
4. **Outline**, which gives the high-level structure of the proposed notebook.
5. **Differentiation**, which explains how it differs from existing cookbooks.

The same guidelines say that proposals without concrete implementation plans are generally not accepted.